Skill sharing in Claude passes a packaged process to colleagues. When a variance commentary skill is shared with financial planning and analysis (FP&A), analysts can run it on their own cost centers and receive commentary in a matching format. The option exists on Team and Enterprise plans, except where the organization has sharing turned off. Recipients can turn the shared skill on and run it, but they cannot modify it.